**Which form of the Poll for Work request matches your platform?**

Poll for Work is a beta endpoint that long polls the work queue of a self-hosted sandbox environment. The pre-built environment worker in the SDKs and CLI calls it for you, so these requests are reference material. All three forms end in `/v1/environments/$ENVIRONMENT_ID/work/poll` and send the optional headers `anthropic-version: 2026-10-21` and `anthropic-beta: managed-agents-2026-04-01`. They differ in host, authentication and where the workspace is named.

If you call the Claude API at `api.anthropic.com`, authenticate with an API key as a bearer token:

```bash
curl https://api.anthropic.com/v1/environments/$ENVIRONMENT_ID/work/poll \
    -H 'anthropic-version: 2026-10-21' \
    -H 'anthropic-beta: managed-agents-2026-04-01' \
    -H "Authorization: Bearer $ANTHROPIC_API_KEY"
```

For Claude Platform on AWS, the region is part of the host name, the request is signed with SigV4, and the workspace goes in the `anthropic-workspace-id` header:

```bash
curl https://aws-external-anthropic.$AWS_REGION.api.aws/v1/environments/$ENVIRONMENT_ID/work/poll \
    -H 'anthropic-version: 2026-10-21' \
    -H 'anthropic-beta: managed-agents-2026-04-01' \
    --aws-sigv4 "aws:amz:$AWS_REGION:aws-external-anthropic" \
    --user "$AWS_ACCESS_KEY_ID:$AWS_SECRET_ACCESS_KEY" \
    -H "x-amz-security-token: $AWS_SESSION_TOKEN" \
    -H "anthropic-workspace-id: $ANTHROPIC_AWS_WORKSPACE_ID"
```

With Google Cloud (Anthropic managed), the project and the workspace both appear in the URL, and the bearer token is an access token printed by gcloud:

```bash
curl https://claude.googleapis.com/v1/projects/$ANTHROPIC_GOOGLE_CLOUD_PROJECT/locations/global/workspaces/$ANTHROPIC_GOOGLE_CLOUD_WORKSPACE_ID/invoke/v1/environments/$ENVIRONMENT_ID/work/poll \
    -H 'anthropic-version: 2026-10-21' \
    -H 'anthropic-beta: managed-agents-2026-04-01' \
    -H "Authorization: Bearer $(gcloud auth application-default print-access-token)"
```

To tell the two cloud forms apart quickly, look for the workspace ID. Claude Platform on AWS sends it as a header, and Google Cloud (Anthropic managed) places it in the path after `/workspaces/`.